The "Before Committing" steps in the Claude Cookbooks contributing guide start with three quality checks: a ruff lint with fixes, a ruff format, and the notebook validation script. A second step tests notebook execution with nbconvert. That step is optional and requires an API key.

```bash
uv run ruff check skills/ --fix
uv run ruff format skills/
uv run python scripts/validate_notebooks.py

# Optional, requires API key
uv run jupyter nbconvert --to notebook \
  --execute skills/classification/guide.ipynb \
  --ExecutePreprocessor.kernel_name=python3 \
  --output test_output.ipynb
```